**Q: I added `cache_control` to every request in my Claude batch, yet only some of them hit the cache. Did I set it up wrong?**

Not necessarily. Prompt caching works with the Message Batches API, but hits come on a best-effort basis, because asynchronous batch requests can be processed concurrently and in any order. Hit rates typically range from 30 percent to 98 percent, depending on traffic patterns.

To improve your odds, include identical `cache_control` blocks in every request, such as `"cache_control": {"type": "ephemeral"}` on the shared system text. Structure requests to share as much cached content as possible, and keep a steady stream of requests so entries don't expire after their 5-minute lifetime. The caching and batch discounts can stack.